**Q: Is there anything in the Claude marketplace for looking into stocks and options?**

Yes. Clear Street is a plugin listed in the Claude marketplace at claude.com/marketplace/plugins/clearstreet, and its listing carries the tagline "Research and Analyze Stocks and Options." The page has an "Add to Claude" link for adding the plugin. The listing refers to the integration as Clear Street MCP and names 23 tools, among them `search_instruments`, `get_option_contracts` and `get_market_data_snapshot`. Stocks and options are the two kinds of security that the tagline names as the plugin's subject for research and analysis.